**Worked example: where $1.25 goes in a Managed Agents research session**

A developer using the Python SDK starts a Claude Managed Agents session (beta, header `managed-agents-2026-04-01`) with a spend cap. The amount is in US cents, so `"125"` means $1.25, and `type` takes its only value, `"limit"`.

```python
session = client.beta.sessions.create(
    agent=agent.id,
    environment_id=environment.id,
    budget={
        "type": "limit",
        "max_list_cost": {"amount": "125", "currency": "USD"},
    },
)
```

The cap is compared against list cost, which sums model tokens, web searches and running time at public rates.

**Non-token charges.** Suppose the agent makes 30 web searches. At $10 USD per 1,000, each costs one cent, for 30 cents in all. Suppose it also runs for two hours; at $0.08 USD per hour that adds 16 cents. Together these take 46 cents, leaving 79 cents for tokens, which are priced at the list price of each model that serves them.

**Near the cap.** Say the exact total reaches 124.6 cents. The session reports `list_cost` as `"125"`, because reported figures are rounded to the nearest cent. Enforcement looks at the unrounded 124.6, finds it under the cap, and admits another model request. A reported value can be off by up to half a cent either way.

**Past the cap.** That request finishes and takes the total over 125. The tool calls in its response still execute, so two more searches would add two cents, plus their running time. Model spend beyond the cap is limited to one request for each thread. A developer who needs to stay under $1.25 at list rates should set the cap lower to leave room for this margin.